**Why two private subnets and a NAT gateway**

An internal Application Load Balancer has to span subnets in two Availability Zones, so subnets confined to one zone are not enough. A gateway container in private subnets also has to call out to Amazon Bedrock for model requests and to the corporate identity provider for sign-in, and a NAT gateway supplies that outbound path. Both needs shape the network prerequisite for the Claude apps gateway AWS example used with Claude Code: a VPC containing two or more private subnets in separate zones, with NAT egress.